`.env` is where the npm scripts of the Chat SDK × Claude Managed Agents quickstart read every setting, by way of `--env-file-if-exists`. Two variables are required: `CLAUDE_AGENT_ID`, the analyst agent, and `CLAUDE_ENVIRONMENT_ID`, the agent's sandbox environment. Both values are printed by `npm run setup`. `ANTHROPIC_API_KEY` is optional, since the SDK discovers CLI credentials after `ant auth login`.